**Timeline: what happens after a federated pod starts**

The pod `inference-worker` runs on a k3s cluster and calls the Claude API through Workload Identity Federation (WIF), authenticating with an OIDC JSON Web Token (JWT) that its cluster signs. Pods on kubeadm, OpenShift and on-premise distributions obtain such tokens the same way.

**The volume is mounted.** The spec sets `serviceAccountName: inference-worker` and declares a `projected` volume named `anthropic-token`. Its `sources` list holds a `serviceAccountToken` with `audience: https://api.anthropic.com`, `expirationSeconds: 600` and `path: token`. The container mounts it at `/var/run/secrets/anthropic.com` with `readOnly: true`.

**The token is written.** Kubernetes places a fresh JWT at `/var/run/secrets/anthropic.com/token`, the path held in `ANTHROPIC_IDENTITY_TOKEN_FILE`.

**The client starts.** With the Python SDK, no arguments are needed:

```python
import anthropic

client = anthropic.Anthropic()
```

The SDK reads the token file variable and four more from the environment: `ANTHROPIC_FEDERATION_RULE_ID` (`fdrl_...`), `ANTHROPIC_ORGANIZATION_ID` (the organization's UUID), `ANTHROPIC_SERVICE_ACCOUNT_ID` (`svac_...`) and `ANTHROPIC_WORKSPACE_ID` (`wrkspc_...`, required when the rule covers multiple workspaces).

**The rule applies.** A federation rule matches token claims and maps them to an Anthropic identity. This pod's rule, `onprem-inference`, points to its issuer with `"issuer_id": "fdis_..."` and maps matching tokens to `"target": {"type": "service_account", "service_account_id": "svac_..."}`. It also sets `"workspace_id": "wrkspc_..."`, `"oauth_scope": "workspace:developer"` and `"token_lifetime_seconds": 3600`. The projected token's audience and lifetime have to be the ones this rule expects.

**The JWT rotates.** Before the 600 seconds run out, the projection writes a replacement to the same path. The SDK reads the file from disk on every exchange and refreshes the Anthropic access token automatically.